**Q: If someone wrote a new CAD backend for Claude for Manufacturing, what's the minimum it has to offer so design-space-explore can make variants?**

The plugin's CAD adapter reference lists four variant operations that every backend has to expose:

- **Read parameters:** list the model's dimensions and which of them drive geometry.
- **Apply a parameter set:** regenerate the model against one set of values.
- **Read computed properties:** mass, volume, bounding box, and whatever else the tool exposes.
- **Create a variant document:** a new document or named configuration, never the base.

The files `parametric-check.md` and `variant-generation.md` are written entirely against this surface, not against the command set of Fusion, which is the only backend the plugin reaches today.